A `404` on a settings change in the Claude Tag API doesn't always mean that the ID in the path is wrong. When `settings.environment_id` refers to no environment or runner pool usable by the organization in that place, the setting is what needs correcting, and the code is `environment_not_found`. A related failure returns `400`: the setting refers to an archived environment and must be replaced with an active one. This beta for Claude Enterprise organizations calls that second case `environment_archived`.